An environment in Claude Managed Agents (beta) has both a name chosen by the developer, such as `my-dev-env`, and an identifier that begins with `env_`. The name goes into the request, and the identifier is read from the object that comes back. With the Anthropic Java SDK the outline is as follows, where the dots stand for a `BetaCloudConfigParams`:

```java
var environment = client.beta().environments().create(
    EnvironmentCreateParams.builder().name("my-dev-env").config(...).build());
```

Calling `environment.id()` afterward returns the `env_` value.